A 3.5x increase in merged pull requests (PRs) per week followed Cognition's internal adoption of a model released in 2024. Scott Wu, CEO of the company behind the AI software engineer Devin, explained the gain by saying that so many more tasks became workable with it. He also said the model's arrival marked the largest jump Cognition had seen to that point in its own internal benchmark score. The model was Anthropic's Claude Sonnet 3.6.